**`anthropic_skill` and its versions on destroy**

`anthropic_skill` is the Anthropic Terraform provider resource for a skill used with Claude Managed Agents, and it lives in the workspace that the provider acts in. Running `terraform destroy` on it deletes the skill and all of its versions, earlier ones included. This is a deletion, unlike the permanent archiving that agents and deployments get. Some provider resources have deletion protection, which is on by default and makes destroy stop with an error while it's on.